**Which field to read for an Invite's ID after deletion in Anthropic's API**

Code that needs the ID of an Invite from a deletion response in Anthropic's beta organization API should read `invite_id`. A second string field exposes an identical value in every case, so switching to `invite_id` does not change the ID obtained. That second field is `id`, which is marked deprecated on the `InviteDeleteResponse` object in favor of `invite_id`.

```
InviteDeleteResponse object
  invite_id: string
  id: string        (deprecated; same value as invite_id)
```